`budget_tokens`, the thinking budget of the Claude API's deprecated extended thinking mode, is tuned from a starting point that depends on the task. Short tasks start near 1,024 tokens, and complex ones start at 16,000 or more. After that, observed results guide the adjustments. On supporting models such as Claude Opus 4.5, raising the budget permits more reasoning, but the returns diminish and latency grows.